# What a Confident Prediction Means in Binder Gauntlet

Binder Gauntlet is a Claude Code skill in Anthropic's `anthropics/life-sciences` GitHub repository for designing and checking de novo miniprotein binders, which are small proteins designed from scratch to attach to a target. It ships with a reference file, `binder-gauntlet/references/honest-limits.md`, that supplies caveats on three subjects: binding evidence, developability and scope. The file's heading says that its language is to be used "verbatim or close to it", and Claude draws on it for the design dossier.

The first caveat sets the status of the results: "Every number in sections 1–5 is a structure predictor's opinion." A reader might treat agreement between predictors as confirmation, but the file rules that reading out. The predictors that check the designs and those used to make them were trained on the same public structure database, so their agreement counts as "correlated evidence, not independent replication."

Controls have a similarly narrow meaning. The pipeline separates a known binder from scrambled and decoy sequences, which shows that it is "not trivially fooled". That result describes the pipeline, and it does not show that the new designs bind.

Confidence scores still have a use. The file cites published calibration saying that confidence filters of this kind raise wet-lab hit rates, meaning the share of tested designs that succeed, by roughly an order of magnitude over physics-only filtering. According to the same calibration, such filters do not predict affinity and do not rank binders by strength.